An operator suspects that a live agent rewrites earlier turns and thereby invalidates reasoning on a Claude model with preserved thinking, but real users must see no difference during the investigation. The Claude API can record its check on replayed `thinking` blocks while passing the model unchanged input. That happens when requests carry the beta header `anthropic-beta: thinking-binding-controls-2026-08-01` and omit `block_binding` from the `thinking` object. The cost of enforcement is a different question, answered by setting `block_binding` on requests in a test slice.